`betas`, an optional list of strings on the Anthropic Terraform provider's `anthropic_beta_bedrock_agent` resource, holds values to send in the `anthropic-beta` header. They are added to `managed-agents-2026-04-01`, which is always sent, and to the `betas` set on the provider itself. A change to this list alone updates the resource in place. Should the API stop accepting one of the values, correct the list and run:

```shell
terraform apply -refresh=false
```